Configure Memory is a Claude marketplace plugin that connects Claude to Configure, a memory shared across AI assistants. Its listing states that Configure receives only what the plugin's actions send, and names three things: the facts the user asks Claude to save, the words Claude searches for, and the memories the user asks it to delete. The listing adds that Configure never receives the user's conversations or Claude's own memory.